For a workflow step to reach the Claude API without a static key, it names the federation rule (`fdrl_...`), the Anthropic organization and the service account (`svac_...`). A workspace ID (`wrkspc_...`), passed as `anthropic_workspace_id`, is optional if the rule targets only one workspace, in which case the step can be this short:

```yaml
- uses: anthropics/claude-code-action@v1
  with:
    anthropic_federation_rule_id: fdrl_xxxxxxxxxxxx
    anthropic_organization_id: 00000000-0000-0000-0000-000000000000
    anthropic_service_account_id: svac_xxxxxxxxxxxx
```

Those inputs configure Workload Identity Federation in Claude Code Action.